A program in a Claude Enterprise organization holds a key with `read:analytics` and now also has to read members, which takes `read:members`. The extra scope can't be attached to the key it already has. The fix is a new Enterprise Admin API key, created in claude.ai with both scopes selected. Move the program to that key and confirm that its calls succeed, and delete the earlier key last, under **Organization settings** > **API**.